# Decision guide: which prompting step fits the problem with Claude?

The recommendations below come from the Claude documentation that served as the knowledge base for the Claude Cookbook guide "Retrieval augmented generation", dated July 2, 2024. Match the problem to the first step worth trying.

**Claude needs to work in a field that is new to the application.** Put domain-specific context in the prompt. A key advantage of prompting is that it adapts a model to a new domain without retraining. A team moving an assistant from billing questions to shipping questions can supply shipping terms and policies in the prompt and leave the model itself unchanged.

**Claude reads the instructions differently from how they were meant.** Add examples. Showing sample inputs with the desired outputs helps reduce misinterpretation of instructions.

**Claude routes ordinary support tickets well but stumbles on unusual ones.** Choose examples that show edge cases, meaning tickets that do not fit the common pattern. Providing such examples can improve Claude's performance at ticket routing.

**The work should happen in a spreadsheet.** Start with Claude for Sheets. The quick way in is to make a copy of the Claude for Sheets template workbook that Anthropic provides.

| Need | First step |
|---|---|
| New domain | Domain-specific context in the prompt, no retraining |
| Misread instructions | Examples in the prompt |
| Hard-to-route tickets | Examples of edge cases |
| Fast start with Claude for Sheets | Copy Anthropic's template workbook |

The first three rows all change the prompt, so they can be combined: a ticket router can carry both product context and edge-case examples.